Kwame maintains the collector that receives his company's traces. The address he reads from Terraform has no path on the end, yet his server sees requests arriving at `/v1/traces`, and he wants to know where the difference comes from.

In the `anthropic_beta_telemetry_destinations` data source of the public beta Anthropic Terraform provider, each item's `endpoint_url` is the base URL of the destination's OTLP/HTTP endpoint, exactly as it was registered. On delivery, the API appends the per-signal path, such as `/v1/traces`, to that base URL.

The exception is when `traces.endpoint_url` is set. That attribute is the full URL the API posts traces to, and in that case the per-signal path is not appended. To find the real target, Kwame checks `traces.endpoint_url` first. If it is `null`, traces go to `endpoint_url` with `/v1/traces` added.